An `anthropic_access` event in your Compliance API Activity Feed on Claude Platform means that someone at Anthropic viewed your data. The event comes from Access Transparency, the feature that records such access. To learn why the access happened, look up the event's reason in the reason codes, which describe the types of reasons Anthropic would access content. You can verify the events themselves with the transparency log.